Best-effort is how cache diagnostics operates in the Claude Messages API: the comparison between a request and its predecessor can come up empty, but it never holds the request back or turns it into a failure. Two response shapes signal a missing answer. The first says diagnostic information was not available, and the second says the comparison was still running.

```json
"diagnostics": { "cache_miss_reason": { "type": "unavailable" } }
```

```json
"diagnostics": { "cache_miss_reason": null }
```